A meeting-notes app on the Claude API is getting a new step: before summarizing a transcript, it measures the text to decide whether to break it into parts. The team keeps an internal wiki listing each Claude Platform feature it uses alongside that feature's published eligibility, and the developer needs to fill in the HIPAA column for the new step.

The step uses token counting, which estimates the number of input tokens in a message before it is sent to Claude. Token counting on Claude Platform is eligible for HIPAA readiness, so the entry is "Eligible". The applicable endpoint is `/v1/messages/count_tokens`, which the Python SDK calls through `client.messages.count_tokens`.

Zero data retention is a separate status and deserves its own column. Token counting is eligible there as well, but that eligibility carries restrictions for Covered Models.